**Q: What does a claude-for-manufacturing downtime record look like for a machine that's diagnosed but still down?**

The downtime record contract, which `breakdown-diagnosis` emits and `daily-production-report` consumes, includes a sample YAML record of a spindle failure that has been diagnosed while the technician has not yet finished. These lines from it show the pattern for an ongoing stoppage:

```yaml
ended_at: null
duration_minutes: null
source_system: breakdown_diagnosis
safety_flagged: false
safety_reason: "none of the safety triggers shown"
diagnosis_state: advisory
technician_step: pending
```

A null `ended_at` means the machine is still down, and `duration_minutes` stays null with it. The `advisory` state marks the diagnosis as advice, and `pending` means the chain has paused and is waiting for the technician. In this sample the safety flag is false and still comes with a stated reason.